**Making work findable again: habits for members of a CMEK organization on Claude Enterprise**

In a Claude Enterprise organization that encrypts data with a customer-managed encryption key (CMEK), what search can find depends on the kind of content and when it was added. Pick the habit that fits what you'll want to find later.

**For Cowork sessions in the cloud, rely on the title.** These sessions aren't indexed, and search matches nothing but their titles. A search for "freight costs" won't surface a session titled "Q3 vendor comparison" merely because freight costs were discussed inside it.

**For scheduled tasks, expect the same when they run in the cloud.** Cloud runs of scheduled tasks are included among Cowork sessions in the cloud. Search by words in the title, since the content of the run isn't indexed.

**For content added around or after key setup, check the date.** Two groups might be missing from results until their next update:

- whatever was added on the day the organization added its key;
- whatever was added between key setup and December 10, 2026, if the key was added before that date.

An empty result for such content can simply mean that it hasn't been updated since it was added.

**For chat search on a phone, update the app first.** Claude for iOS earlier than 1.260916 and Claude for Android earlier than 1.261123 put chat search terms in the request URL. From there, the terms might be recorded in logs that your organization's key doesn't cover. Updating the app keeps chat search terms out of the URL.